It is late, and Amadou is halfway through migrating a nonprofit's donation site when he has to stop. He wants to leave a short note on where the project stands and what comes next, so that tomorrow's Claude Code session can pick up the thread.

The Remember plugin for Claude Code provides a slash command for this. Before ending the session, Amadou types:

```
/remember
```

The command creates a concise handoff document for the next session. It captures three things: the current project state, the next steps, and important context. Remember already saves and restores sessions automatically through hooks, so `/remember` is the step Amadou takes himself when he wants a handoff saved at the point he stops. When he starts a new session the next day, Claude will already have context from his previous work.